The math reference of the `k12-lesson-plan-creation` skill in anthropics/k12-teacher-skills sets an approach for each grade band when a lesson is not confirmed as Illustrative Mathematics. Grades 3–5 are problem-based with gradual release and use array/area models in the Discuss phase. Grades 6–8 are problem-based and use ratio tables, double number lines and coordinate graphs. Grades 9–12 use mathematical modeling and formalize notation in Synthesize, not Launch. All of these bands follow the sequence Launch → Explore → Discuss → Synthesize → Exit Ticket.